A practice owner reads a review of a widow's private holdings and notices it says nothing alarming about cash. She wonders whether that means cash is fine or whether the balance never arrived.

The alts-brief skill in Anthropic's Claude for Financial Advisors plugin is written to remove that ambiguity. Its flags depend on inputs such as the IPS (investment policy statement) target, the cash balance and each position's as-of date. When one of those is missing and a flag can't be evaluated, Claude is told to name the flag and say what's missing instead of dropping it from the list. The skill explains that a flag that silently disappears reads as "nothing to worry about here," which differs from "this couldn't be checked." Had the cash balance been absent, the owner would see the cash flag listed with that gap stated.